**Quick sanity check: does "removing a channel" in Claude Tag archive it in Slack? My teammates still need the message history.**

No, Slack is left exactly as it was. Removal doesn't delete the Slack channel, doesn't archive it, and doesn't change the channel or any message in it, so your teammates keep their history.

The deletion happens on the Claude Tag side. The data that Claude Tag holds for that channel is deleted, including its settings, its sessions, and its memory, which is what Claude keeps about the channel between sessions. That deletion can't be undone. This applies whether an organization owner removes the channel in claude.ai or you use the Claude Tag API, which is in beta and limited to Claude Enterprise organizations.